**What is Ramp Router, and why does it show up in the Claude Marketplace?**

Ramp Router is an AI router, meaning a service that sits between an application and several AI models and passes each request along to one of them. The Claude Marketplace lists it in that category and labels it as powered by Claude. Its stated purpose is to help businesses build with leading AI models through one endpoint, so an application talks to Ramp Router and reaches the supported models from there. The listing also describes routing by task, a view of AI usage and spend, and the ability to keep the same integration as models change.